**Multi-cluster MCP tunnel in Claude Enterprise: which credentials are shared and which are per cluster?**

The best practices point in opposite directions for the two credentials. Connect tokens are per install, and your own certificate authority (CA) is shared between clusters.

- **Connect token:** Give every install of the tunnel stack its own, so that revoking one keeps the others connected.
- **CA:** A tunnel holds at most two, and each install with a setup token adds one. Sharing your own CA keeps room for a CA replacement.

On Helm, the `tunnel-connect` Secret holds the connect token and `tunnel-ca` holds your own CA. Those Secret names change when you replace a connect token or your own CA.